# Decision Guide: Choosing an Architecture in the Feature Development Plugin

Anthropic's Feature Development Plugin, run with the `/feature-dev` command, holds off on code while it guides the user through understanding the codebase, clarifying questions and architecture design, and it also covers quality. According to its README, this yields better-designed features that integrate with existing code. Two of the user's inputs shape the design.

## First input: the Phase 3 answers

In Phase 3, Clarifying Questions, the workflow presents every question in an organized list and waits for answers before going further. The README marks the phase as critical: nothing should be ambiguous once design begins.

## Second input: the Phase 4 choice

Phase 4, Architecture Design, launches 2-3 `code-architect` agents, the plugin's design agents, each with a different focus. The pros and cons below come from the README's sample output for an OAuth feature and describe that case.

| Focus | What it favors | Pros in the sample | Cons in the sample |
|---|---|---|---|
| Minimal changes | Smallest change, maximum reuse | Fast, low risk | Couples OAuth to existing auth, harder to test |
| Clean architecture | Maintainability, elegant abstractions | Clean separation, testable, maintainable | More files, more refactoring |
| Pragmatic balance | Speed plus quality | Balanced complexity and cleanliness | Some coupling remains |

A user who wants to reuse as much as possible would look to minimal changes, while one who puts maintainability first would look to clean architecture. Pragmatic balance is the focus that weighs both speed and quality.

The user does not compare the designs unaided. Claude reviews every approach, forms its own opinion about which suits the task, lays out the trade-offs with a recommendation, and asks which approach the user prefers.